A climbing gym's membership platform has a helper that stamps incoming agent requests with an arrival time and a locally generated ID, which the developer planned to use for expiry and duplicate detection. The signed token already carries better values.

In a workload authorization grant, the JWT that identifies an agent in Claude Managed Agents (in beta, available by request), Anthropic sets four such claims:

```json
{
  "iat": 1796745600,
  "nbf": 1796745585,
  "exp": 1796745645,
  "jti": "K7QZ3M2XVBN4WJ5RT6YHCD2PLE"
}
```

`iat` is the issue time, `nbf` the not-before time, `exp` the expiry time, and `jti` a unique ID. The authorization server checks that the current time falls between `nbf` and `exp`, and it allows a few seconds of clock skew if it also checks `iat`. It rejects a grant whose `jti` it has already accepted.